**Worked example: observing and metering a research run in Claude Managed Agents**

A developer runs the Claude Cookbook orchestrator-pattern notebook (July 2, 2026), in which a frontier orchestrator sends briefs to cheap search workers. She wants to see the delegation and learn where the money goes.

Her setup begins with the Python SDK at version 2.0.0 or later:

```python
%pip install -qU "anthropic>=2.0.0" python-dotenv
```

```python
import os
import anthropic
from dotenv import load_dotenv

load_dotenv()
BETAS = ["managed-agents-2026-04-01"]
ORCHESTRATOR_MODEL = os.environ.get("COOKBOOK_ORCHESTRATOR_MODEL") or os.environ.get(
    "COOKBOOK_COORDINATOR_MODEL", "claude-fable-5-1"
)
WORKER_MODEL = os.environ.get("COOKBOOK_WORKER_MODEL", "claude-sonnet-5-5")
client = anthropic.Anthropic()
```

She sets none of the model variables, so `claude-fable-5-1` orchestrates and `claude-sonnet-5-5` does the reading. `COOKBOOK_COORDINATOR_MODEL` is the older name for the orchestrator setting. Each `client.beta.agents.create` call receives `betas=BETAS`, since the feature is behind that beta.

Before fanning out, she decides on a session budget, which acts as the guardrail when the orchestrator spreads work over parallel workers.

During the run she reads the session event stream. Three events let her track delegation as it unfolds: `thread_created`, `thread_message_sent` and `thread_message_received`. The tools behind that traffic, such as the orchestrator's `create_agent` and the workers' `send_to_parent`, came from the server automatically through the orchestrator's `multiagent` block.

For cost attribution she turns to the typed per-thread cumulative usage. Every worker instance has its own session thread, so reading `usage.list_cost` for each thread tells her what each part of the run cost. She can then set those figures beside the bill of a solo frontier agent run on the same question.